**Q: I'm prototyping with Claude Managed Agents and haven't written a system prompt or picked tools yet. What's the least I can send to get an agent created?**

Two fields are enough: `name`, a human-readable string, and `model`, the Claude model ID. The agent is the saved configuration that sessions reference by ID, and everything else on it is optional: `system`, `tools`, `mcp_servers`, `skills`, `description`, `multiagent` and `metadata`. A minimal JSON body for `POST /v1/agents` is:

```json
{
  "name": "Prototype agent",
  "model": "claude-opus-5-6"
}
```

Neither a system prompt nor a tool list is needed at creation. Agents are versioned and updated in place, so you can fill in the optional fields on this same agent as your prototype develops.